**Q: Our Claude Desktop Code sessions get settings from a Claude apps gateway. I put a key in the laptop's `managed-settings.json`. Is that enough?**

Usually not. By default, a Code session in Claude Desktop on third-party (3P) that receives a Claude apps gateway's `code` settings ignores most keys in the device's Claude Code managed settings. The same holds for a session that gets server-managed settings. Add your key to the gateway or server-managed settings too, unless the guide you are following rules those out. Keep the reach in mind when you do: server-managed and gateway settings also apply to Claude Code outside Claude Desktop, for example in the terminal.